A math homework helper wants a side panel that fills with Claude's reasoning while the answer is being prepared. The developer's stream handler only recognizes `text_delta`, so it has no route for the reasoning.

On the Claude Messages API, thinking output is streamed with `thinking_delta` and `signature_delta` events. A message can contain several content blocks, such as `text`, `tool_use` and `thinking`. Reply text arrives as `text_delta`, while thinking has these two event types of its own. The homework helper's handler needs to recognize both `thinking_delta` and `signature_delta` alongside `text_delta`, which lets it keep thinking apart from the answer shown to the student.

Recovery code should treat thinking differently from text too. A thinking block cannot be partially recovered when a stream is interrupted, and streaming resumes from the most recent text block.